**Fragmented tools, limited trust, and the design of Claude Science**

A biologist's working day moves through many kinds of task. The foreword to Anthropic's Claude Science product guide lists literature, experiment design, data wrangling, analysis, figures, and writing. The software for this work is scattered across PubMed, Jupyter, R, a cluster terminal, scientific data renderers, spreadsheets, and more. That spread of tools across one person's day is the problem Claude Science is meant to address.

Trust is a second obstacle. Anthropic carried out internal research based on interviews with researchers in chemistry, physics, biology, and computational fields. It found strong demand, with 91% of scientists wanting more AI in their research. It also found that 79% ranked trust and reliability as their number-one barrier to adoption.

Anthropic describes Claude Science, currently in beta, in terms that touch both findings. It is one application covering every digital step of life science, and it is built to run next to the scientist's data. The results it is built to produce are ones that can be traced, reproduced, and defended. The scope has a stated limit: Claude Science is intended for research use, and it is not designed for making clinical or diagnostic decisions.

The application is one member of a broader Claude product family. Anthropic's guide names these products as belonging to that family:

- Claude Chat
- Claude Cowork
- Claude Code
- Claude for Microsoft 365
- the Claude Platform
- Claude Managed Agents